**Walkthrough: one open role on Braintrust**

This example follows a hypothetical role through Braintrust, an AI-powered recruiting platform, using the capabilities described in Anthropic's case study of the company.

1. **Writing the posting.** The client starts with the Job Description Generator, an assistant powered by Claude. It helps produce a compelling posting quickly, with the goal of bringing in more qualified applicants.

2. **Looking for candidates.** Semantic Search belongs at this step, though Braintrust was still developing it at the time of the case study. The feature is designed so that a recruiter can look for candidates with a natural language query rather than rigid filters.

3. **Interviewing.** An AI-conducted interview may run 30 or 60 minutes, and producing each next response requires passing a lot of information to the model. Emma Teng, Braintrust's Head of AI and Data, said that Claude's context window of 200,000 tokens helped the implementation here. The context window is the amount of text the model can take in at once, and Braintrust found this size invaluable for long interactions.

4. **Making the hire.** The case study reported that close to 90% of hires on the platform came from matches rated good or great.

5. **The job seeker's side.** A candidate gets personalized job recommendations and insight into where they stand. That information lets the person spot skill gaps and connect with mentors to strengthen their qualifications.